**Q: If I only need to look up existing Zoom whiteboards through Whiteboard MCP, it's `list_whiteboards` and `get_a_whiteboard`, right?**

That's right. On the Zoom Whiteboard MCP server, `list_whiteboards` lists the whiteboards accessible to the current user or admin context, and `get_a_whiteboard` retrieves one whiteboard by its `whiteboard_id`.

Those two are also the tools that the read workflow covers in the Whiteboard MCP guide of the Zoom plugin, a partner-built plugin in Anthropic's knowledge-work-plugins repository. The plugin's tools reference marks each of them "Covered by the read workflow in this guide." The other six Whiteboard MCP tools create or update whiteboards and carry a note to validate the request schema before use.